Lena maintains a batch tool that removes many Claude chats in parallel. Replies arrive out of order, and she has been keeping a fragile side table to match each reply to the request that caused it.

The response of the Claude API's Delete chat compliance endpoint, `DELETE /v1/compliance/apps/chats/{claude_chat_id}`, already says which chat it concerns. Its `claude_chat_id` field is a string with the ID of the Claude chat that was deleted, so Lena can key her log on that value. The response also has a `type` field, a constant string confirming the deletion, with the default value `claude_chat_deleted`.

Because `type` is optional, her parser should not break when it is missing. The response's `id` field is deprecated in favor of `claude_chat_id`. Each confirmed entry in her log represents a chat, with its messages and files, that is permanently gone and cannot be restored.